An estimate that lands roughly 15-20% below the real Claude token count on ordinary text, and misses by much more on source code or text in languages other than English, is what OpenAI's `tiktoken` tokenizer produces. The error is an undercount, so input looks smaller than it is for Claude. Calling `POST /v1/messages/count_tokens` on the Claude API gives the accurate number.